Midway through a lesson or a code sample about Claude, a reader may meet a concept that needs looking up. Whether the concept concerns Claude itself or language models, Claude Platform has one page devoted to key terms and concepts of both kinds. That page, found at https://platform.claude.com/docs/en/about-claude/glossary, is the Glossary.